While reviewing a colleague's pull request, Adaeze notices that the new AWS call signs correctly and targets the right conversation, yet nothing in the address says which workspace it belongs to. She wonders whether a piece of the URL is missing.

The URL is complete. For the beta Claude Managed Agents Send Events endpoint on Claude Platform on AWS, the address holds only the region and the session ID: `https://aws-external-anthropic.$AWS_REGION.api.aws/v1/sessions/$SESSION_ID/events`. The example names the workspace in a request header instead:

```bash
-H "anthropic-workspace-id: $ANTHROPIC_AWS_WORKSPACE_ID"
```

Adaeze suggests adding that line beside the SigV4 options and reading the value from the `ANTHROPIC_AWS_WORKSPACE_ID` environment variable, as the AWS example does. The Google Cloud (Anthropic managed) example differs here, because it places the workspace ID in the URL path.